**`auth.environment_variable.injection_location`**

In the Anthropic Terraform provider (public beta), `auth.environment_variable.injection_location` belongs to the `anthropic_beta_vault_credential` data source, which reads a credential stored in a vault. It describes where in the outbound request the secret value is substituted, using two read-only Boolean attributes. `body` says whether the placeholder is substituted in the request body, and `header` says whether the placeholder is substituted in request header values.

```
auth.environment_variable.injection_location
  body   (Boolean)
  header (Boolean)
```